**Plugin servers that follow the session's directory**

One directory's settings can enable a plugin that another directory's settings do not. When a Claude Code session changes directory, the bundled Model Context Protocol (MCP) servers adjust to match: those of plugins enabled in the destination get connected, and those of plugins that are no longer enabled get disconnected. A plugin that needs an install is passed over. This behavior requires Claude Code v2.1.246 or later and happens when the session is moved with `/cd`.